**Custom artifacts in Claude**

A custom artifact is an interactive page that Claude builds from scratch for one person's request. Trackers, quizzes, planners and intake forms are typical. The first working version appears next to the conversation, and the artifact has a link of its own, which lets a team share it and work in it together.

Custom artifacts sit alongside Claude's named kinds of artifacts, which cover common work such as documents, presentations and designs. The custom route is meant for work that none of those kinds fits. A person may say which kind they want, or simply describe the job and leave the choice to Claude.

Any conversation can be the starting point. The person first explains what the page is for and, if a problem lies behind the request, what gets in the way. A useful opening names both: "I want one place to see which launch tasks are behind, because right now they're spread across three spreadsheets." Next comes a short interview. Claude often asks a few questions before building, such as who will use the page and what it needs to show. When Claude does not ask, the person should ask Claude to interview them. Once the idea is clear, a direct instruction such as "Build this as an artifact" gets the page built.

Besides opening beside the conversation, the artifact is saved on the Artifacts page in the sidebar. From there it can be reopened later on the web, in the desktop app or in the mobile app.